The Company Research Document is the output of Task 1 of the initiating-coverage skill in Anthropic's financial-services repository. It runs 6,000-8,000 words and covers a company overview and history, management bios, products and services analysis, an industry overview, competitive analysis, TAM (total addressable market) sizing and a risk assessment. The skill specifies bios of 300-400 words each for 3-4 executives, an analysis of 5-10 competitors, and 8-12 risks across 4 categories.